Metaview's evaluation system for application review is, by the company's account, one that "learns from every decision recruiters make and evolves with them." Metaview contrasted this design with what it described as the usual approach: most evaluation systems, it said, set their criteria upfront and get rebuilt every time preferences change. The claim comes from the Code with Claude session "How Metaview built self-improving prompts for application review."